**A `-32602` error or a removed frame when testing an MCP App**

Two outcomes in the MCP Inspector web client's Apps tab come from the host enforcing the app's grants. In the first, the app's frame is taken away with an explanation displayed, which happens when the frame attempts to leave the document that the host loaded. In the second, the view's `tools/call` fails with `-32602` and the server never receives it. That refusal applies when the server doesn't list the requested tool, or when `"app"` is excluded from the tool's `_meta.ui.visibility`.